A 400 error after sending `"fallbacks": "default"` with the `server-side-fallback-2026-06-01` beta, which rejects that value, is one example of an error on the `fallbacks` field. A second type of symptom is a safety classifier refusal returned with no retry, as when default routing silently drops a model the caller can't access and none remains for the category. A third is an answer from a model the developer didn't expect. All three are problems that can arise with server-side fallback, the Claude API beta for retrying refused requests on another model.